A procurement analyst wants an agent to read supplier quotes that arrive as uploaded files and web pages. She worries that a supplier could hide instructions in a document and steer the agent. That is an indirect prompt injection, an attack that arrives through external data rather than through what a user types.

Anthropic's guide "Zero Trust for AI Agents" answers this with input isolation, which treats all natural-language inputs as untrusted. User-provided text, uploaded documents and retrieved content all pass through validation before they influence agent behavior. For the analyst, each quote is checked as untrusted material before the agent acts on it. The guide cites Microsoft's Spotlighting technique, which works by clearly delimiting untrusted content, as reducing indirect injection attack success from over 50% to under 2%.